A physician advisor at a payer asks a pointed question before a pilot: when a check fails, will the automated reviewer turn a request down or hold it for more information?

The `prior-auth-review-skill` from Anthropic's anthropics/healthcare repository answers this with a decision policy rubric in `references/rubric.md`, which sets the outcome when validation checks fail. The SKILL.md summary says that STRICT policies (provider verification, invalid codes, criteria NOT_MET) lead to automatic DENY, that LENIENT policies (insufficient evidence, missing policy) lead to automatic PEND, and that unclear cases fall back to PEND.

The README describes the default differently: in default mode the AI recommends APPROVE or PEND only and never recommends DENY. Because the two documents differ, the advisor should read `references/rubric.md`, where the logic is configured. Any recommendation is a draft that requires human review.